*A team lead planning a rewrite asks:* "Our prototype runs on Claude's Agent SDK, and the production service has to be in Java. I assume there's a Java build of it that we just swap in?"

There isn't one at this point: the Agent SDK is not yet available for Java. The Claude API Java SDK covers the Claude API itself, and it also supports tool use with annotated classes, which is in beta. Plan the Java service around those two pieces, meaning direct Claude API calls plus beta annotated-class tools if Claude needs to call your code. Any part of the prototype that depends on the Agent SDK has no Java equivalent to port to yet.